The AccuWeather® plugin for Claude, found in the Claude marketplace, gives access to forecasts on several time scales. Its listing names Minute-by-Minute® precipitation forecasts, hourly forecasts and daily forecasts. The same listing says the plugin also gives access to severe weather notifications, alongside those three kinds of forecast.